**I'm new to hillclimb eval reports. I have a pass/fail check, a numeric score and a grader that writes out its reasoning. Will `report.html` show all three as plain averages?**

No. In the hillclimb/v2 `state.json` schema, each `Metric` (one grading criterion) has a `kind` that decides how it is displayed, and there are three values:

- `"binary"` is shown as a percentage along with the count, n/N.
- `"float"` is shown as mean±sd.
- `"judge"` is a float score that comes with an `explanation` for each rep, meaning each repeated run of a case.

Your three checks map onto those in order:

```json
[
  { "id": "passed", "kind": "binary" },
  { "id": "similarity", "kind": "float" },
  { "id": "quality", "kind": "judge" }
]
```